**Half-finished rename, failing requests**

A find-and-replace that updates the request's main model to `claude-fable-5-2` can miss a second model name sitting elsewhere in the configuration. If that second name still refers to Claude Fable 5 or Claude Opus 5.5 and it identifies an advisor, the Messages API answers with a 400 error. The remedy is to write `claude-fable-5-2` or `claude-mythos-5-2` there, as no other value is accepted when Claude Fable 5.2 is the executor of the advisor tool (beta).